An IT administrator is reporting Claude skill usage for the support team and notices activity from Omar, who moved to another team at midday on the date in question. The result is correct. On the Claude API's beta Get Skill Usage endpoint (Claude Enterprise plan, `read:analytics` scope), an `rbac_group_id` filter matches users who held the RBAC (role-based access control) group at any point during each covered UTC day. This is called time-of-usage attribution, and Omar held the group that morning.

```
GET /v1/organizations/analytics/skills?date=2026-04-08&filter[]=rbac_group_id:{id}
```

For `{id}`, the administrator can supply either the tagged id, `rbac_group_...`, as emitted in responses and by the spend-limits API, or the bare group UUID. Whichever form her script already stores will work.